A misspelled word or a dead link in the Model Context Protocol (MCP) Governance Working Group charter can be corrected without seeking group consensus and Core Maintainer approval, and so can a sentence reworded with its meaning intact. A change to the meaning, scope or applicability of a rule is substantive and does require both steps. The charter calls this dividing line the editorial/substantive distinction, and the first kind of change an editorial fix.